One location for a user's projects and artifacts, whichever of two parts of Claude they came from, was among the changes Anthropic reported on July 7, 2026. Its changelog entry said "your projects and artifacts from both are in one place." The two parts that now share this home, by Anthropic's account, are Chat and Claude Cowork.